Elliot, a QA lead, opens the settings of his stalled regression-report job and looks for a highlighted field that would show what is wrong. He finds none, and assumes the configuration must be fine.

His job is a Claude Code cloud scheduled task, a saved setup that runs automatically in the cloud (research preview). Under **History** it warns: "The last run didn't start because some of its settings weren't accepted." The dialog doesn't mark which setting was rejected, so the absence of a highlight tells him nothing.

On the task's detail page, Elliot opens the menu next to its name, selects **Edit** and checks each setting, including the task's:

* name
* prompt
* model
* repositories
* environment
* connectors
* triggers

The warning stays under **History** until a later run starts.